**The `mcp_tool_result` content block**

`mcp_tool_result` is the block in which the MCP connector (a beta Messages API feature for calling remote Model Context Protocol servers) returns a tool's output. Its `tool_use_id` matches the `id` of the `mcp_tool_use` block that records the call. `is_error` is a boolean, and `content` is an array holding `text` blocks, plus `image` blocks when you get images from MCP tools.

```json
{
  "type": "mcp_tool_result",
  "tool_use_id": "mcptoolu_014Q35RayjACSWkSj4X2yov1",
  "is_error": false,
  "content": [
    {
      "type": "text",
      "text": "Hello"
    }
  ]
}
```